`developerModeEnabled` is a boolean managed-configuration key in Claude Desktop on 3P, labeled "Allow Developer Mode" and available since version 2.37337.1. It lets users turn on Developer Mode. When it is off, the app's developer tools and the option to install an unpacked extension are unavailable. Unpacked extensions that are already installed keep working, and an extension folder that someone copies into the app's extensions folder is not blocked. Packaged (`.mcpb`) extensions follow `isDesktopExtensionEnabled`, not this key.